**`auth=oidc` in self-hosted Claude Managed Agents logs**

`auth=oidc` appears in the server's log for every request that a single sign-on token authenticated. Alongside it, a self-hosted Claude Managed Agents server logs the `name` of the issuer, taken from its `auth.issuers` entry, and the caller's subject as `sub=`. Such requests carry the OpenID Connect (OIDC) token in this header, which works on any route that accepts the server API key:

```
Authorization: Bearer <token>
```